Because the choice to assert an IP right belongs to the approver and not to a triage, Claude is told never to turn an infringement triage into an enforcement letter automatically. Drafting sits in separate skills, `/ip-legal:cease-desist` and `/ip-legal:takedown`, which the practice profile's approval chain gates. The skill that imposes this limit, and that itself drafts no cease-and-desist, takedown or complaint, is `/infringement-triage` in the ip-legal plugin of Anthropic's claude-for-legal repository.